**Q: Can Claude build a slide deck for me, or should I expect several rounds of fixing?**

Current Claude models, including Claude 4.6 and later models and Claude Haiku 4.5, create presentations, animations and visual documents while following your instructions closely. The first attempt is usually usable. For the best results, ask for the design qualities you want by name. This prompt works as a template, with your subject in place of `[topic]`:

```text
Create a professional presentation on [topic]. Include thoughtful design elements,
visual hierarchy, and engaging animations where appropriate.
```

The wording requests three things explicitly: design elements, visual hierarchy, and animation where it suits the content.